**Q: I've got the tool list from an MCP server. Now which message triggers one of those tools, and how do I get the output back?**

The message that triggers a tool is `CallToolRequest`. In the Model Context Protocol (MCP), the MCP client, which bridges your application server and MCP servers, sends this request to tell the MCP server to run a specific tool with particular arguments. The server returns the execution results in a `CallToolResult`.

With an MCP server for GitHub, for example, the client in your server sends a `CallToolRequest`, and the `CallToolResult` that comes back carries the data the tool produced, such as a user's repositories. This pair is one of the two main message exchanges in the MCP specification that developers work with, the other being `ListToolsRequest`/`ListToolsResult` for listing tools.